An id that begins with `wrkspc_` identifies a workspace, and a Java developer needs somewhere to put it whenever the Claude API key in use is not scoped to just one workspace. In the Anthropic Java SDK its place is a header set on the client builder, through `.putHeader(...)` after `AnthropicOkHttpClient.builder()`. The header is called `anthropic-workspace-id`.

```java
AnthropicClient client = AnthropicOkHttpClient.builder()
    .fromEnv()
    .putHeader("anthropic-workspace-id", "wrkspc_...") // name, then workspace id
    .build();
```